The organizer of an e-sports league is adding a chat command that tells an agent to repair the bracket website's code. She has been hunting for a dedicated "commit and push" API call to wire to the command.

In Claude Managed Agents (beta), she states the job in plain text instead. Once the agent declares the GitHub MCP server, which lets it create branches, commit changes and push them, and a session has the repository mounted, the instruction goes in as a `user.message` event. In Python, with the SDK `client` and that `session`:

```python
client.beta.sessions.events.send(
    session.id,
    events=[
        {
            "type": "user.message",
            "content": [
                {
                    "type": "text",
                    "text": "Fix the type error in src/utils.ts, commit it to a new branch, and push it.",
                },
            ],
        },
    ],
)
```

Her chat command supplies the `text` value. The mounted repository should include an `authorization_token`: a public repository clones without one, but `git push` then fails.